**`MessageDeltaUsage` fields**

`MessageDeltaUsage` is the `usage` object of the `message_delta` event in a Claude Messages API stream. Its token counts are cumulative. `output_tokens` is always a number, while `input_tokens`, `cache_creation_input_tokens` (input tokens used to create the cache entry) and `cache_read_input_tokens` (input tokens read from the cache) are each a number or null. The object also includes `output_tokens_details` and `server_tool_use`, both of which can be null.